**What you can do freely in a long session**

Kwame, a freelance developer watching his costs, has become overly careful in Claude Code. Once a conversation grows long, he stops touching files and settings for fear that everything will be reprocessed.

Claude Code's prompt cache lets the API reuse the unchanged start of each request. Actions that only append to the end of the conversation, or that don't touch the request at all, keep it:

- editing files in the repository
- editing CLAUDE.md mid-session
- switching between the Manual and accept edits permission modes
- changing output style
- invoking skills and commands
- running `/recap`
- rewinding the conversation
- spawning a subagent

Kwame should watch two related cases. A skill or command whose `model` value applies can be a model switch for that turn, and so can entering or leaving plan mode under the `opusplan` model setting.